A data engineer sits in front of an empty folder and needs to know which subfolders to make for his Claude Code add-on. The plugin-structure skill from Anthropic's plugin-dev plugin gives the pattern that every Claude Code plugin follows:

```
plugin-name/
├── .claude-plugin/
│   └── plugin.json
├── commands/
├── agents/
├── skills/
│   └── skill-name/
│       └── SKILL.md
├── hooks/
│   └── hooks.json
├── .mcp.json
└── scripts/
```

The file `.claude-plugin/plugin.json` is the required manifest, which defines the plugin's metadata and configuration. Slash commands go in `commands/` and subagent definitions in `agents/`, both as .md files. Each skill gets its own subdirectory under `skills/`, and each of those needs a `SKILL.md`. Event handler configuration goes in `hooks/hooks.json`, MCP server definitions go in `.mcp.json`, and helper scripts and utilities go in `scripts/`.